# Briefing: Where job-post-builder Stops to Check

**Subject.** job-post-builder is a skill in Anthropic's Small Business plugin, which lives in the GitHub repository anthropics/knowledge-work-plugins. This briefing covers the checks that are built into the skill's opening step.

**Order of work.** Phase 1 is the role intake. It gathers everything needed about the role, and research and writing start only afterward.

**Guessing.** The intake instructions forbid Claude from guessing at a field in order to avoid a question. They single out compensation and credentials, on the grounds that a wrong assumption about either costs more than asking would.

**Pay.** The compensation field asks for the salary band if the user has one. Claude is also instructed to flag that the range needs HR or legal sign-off. More broadly, Anthropic states that the plugin does not provide financial, tax, legal or HR advice, and that its outputs should be reviewed by the user and, where appropriate, a qualified professional before use.

**Offer letter.** The way the offer will be delivered is settled during intake, which makes the correct Phase 5 and 6 path clear before writing begins. There are two options, and each has a defined stopping point:

| Option | What the skill does | Where it pauses or ends |
|---|---|---|
| Send via DocuSign | Opens DocuSign in Chrome, uploads the letter, sets up the envelope | Saves a draft for review before sending |
| Word doc only | Saves the offer letter as a `.docx` | Stops, and the user handles routing |

A user who has already named a delivery preference is asked to confirm it rather than to state it again.